**Restricting tool calls from Python: which release added what**

A developer who wanted to switch tool calls off in Claude API requests got that option in the Anthropic Python SDK on 2025-02-28, through version 0.49.0. The narrower control, which switches off only the use of tools in parallel, was older. It shipped on 2024-10-04 in version 0.35.0 as support for disabling parallel tool use.